**Q: Before I let anything edit my privacy config, I'd like to check: `/privacy-legal:customize` is supposed to confirm with me before it writes, correct?**

Correct. For each change, the `customize` skill in the privacy-legal plugin of anthropics/claude-for-legal gives Claude a sequence of five steps: show the current value, ask for the new value, explain what changes downstream, confirm, and then write it to the config. Writing comes last, after you have heard the downstream effects. A guardrail in the skill also limits the scope of the conversation: "One change at a time. Don't re-ask the whole interview." The interview meant there is the plugin's cold-start interview, its first-run setup.